**My computer use run returned after exactly ten API calls with the job half done. What stopped it?**

*Python SDK, using the simplified `sampling_loop` example unchanged.*

Most likely the iteration limit. The sample agent loop, which alternates Claude's tool requests with your results, ends when Claude responds without requesting any tools (task completion) or when it reaches the maximum number of iterations. That maximum defaults to 10:

```python
def sampling_loop(model: str, messages: list[MessageParam], max_iterations: int = 10):
    for _ in range(max_iterations):
        ...
```

Both exits return `messages`, so a return alone doesn't prove success. Pass a larger `max_iterations` for longer tasks, but keep a limit in place: it is a safeguard against infinite loops that could result in unexpected API costs.